A short list of recently updated matters is what a user sees after asking to log an update without saying which matter it concerns. Claude offers that list while asking for the missing slug, because the slug, which identifies the matter, is a required input. This behavior is specified by `matter-update`, a skill in the litigation-legal plugin of the GitHub repository anthropics/claude-for-legal.